`ZoomCCItem` is the object passed to `service.init(...)` in the Android Contact Center examples of the partner-built Zoom plugin (anthropics/knowledge-work-plugins). It carries three values: an identifier, an `sdkType`, and a `serverType`. The `sdkType` is `ZoomCCIInterfaceType.CHAT`, `ZoomCCIInterfaceType.VIDEO` or `ZoomCCIInterfaceType.SCHEDULED_CALLBACK`, depending on the service, while `serverType` is `CCServerType.CCServerWWW` in every example. The video version looks like this:

```kotlin
service.init(
    ZoomCCItem(
        entryId = videoEntryId,
        sdkType = ZoomCCIInterfaceType.VIDEO,
        serverType = CCServerType.CCServerWWW
    )
)
```